An interior-design firm wants a "busiest workspaces" widget, and the developer plans to fetch as many chat transcripts as each Claude project reports. For one renovation project the number says 12, so he assumes twelve chats are waiting.

The Compliance API's `chats_count` field does not always mean chats. That renovation project has `is_coordinated` set to `true`, which marks the new projects experience. Such a project holds remote sessions, in which Claude runs the work, instead of chats, and `chats_count` counts those sessions. The count goes up to 5,000, so a value of 5,000 should not be displayed as an exact total.

The widget should label the figure by project kind: sessions when `is_coordinated` is `true`, chats for a classic project. The sessions are retrieved by listing the project's sessions. These endpoints are limited to Claude Enterprise organizations and need the `read:compliance_user_data` scope.